Compare `AZURE_CLIENT_ID` inside an AKS pod with the `azp` claim of the v2.0 Microsoft Entra token that the pod presents for Claude API Workload Identity Federation, and the two values are equal. Both trace back to the `azure.workload.identity/client-id` annotation value on the pod's Kubernetes service account, which identifies the user-assigned managed identity. That shared value is the identity's Client ID, which this command prints:

```bash
az identity show --resource-group <RESOURCE_GROUP> \
  --name claude-inference-identity --query clientId -o tsv
```